To put new text at the very top of a memory file, Claude uses line number `0`; any other valid number puts the text after that line. In the Claude API memory tool, the number travels in `insert_line`, the text in `insert_text` and the file location in `path`, all part of the `insert` command:

```json
{
  "command": "insert",
  "path": "/memories/todo.txt",
  "insert_line": 0,
  "insert_text": "- Review memory tool documentation\n"
}
```

Your application performs the edit and should confirm it with `"The file {path} has been edited."`